**I'm new to this and not sure how to phrase requests. What would I actually type to Claude to get GIS Cloud doing field or map tasks?**

GIS Cloud's Claude marketplace listing offers a sample for each. For field work, it suggests: "Create a Mobile Data Collection form for pothole inspections with severity, surface type, and photo fields, then bind it to a new layer so my crew can start collecting today." For map work, the example is: "Import this CSV of asset locations, put it on a new layer, and color the points by condition rating." Both are ordinary sentences that name the input or the fields, the destination layer and the desired result.